Unlimited spending is possible when a client for self-hosted Claude Managed Agents automatically resumes turns that stopped at the tool-use limit. A session budget is the safeguard to set in that design. Resuming itself is simple, because a `user.message` is all that the session needs in order to carry on. The error that marks such a stopped turn is `tool_use_limit_reached_error`.